**`ToolError` won't import alongside `betaZodTool`**

*I added both names to one import line from the Zod helper module. I want to reject malformed URLs inside my tool. Anthropic TypeScript SDK.*

The two names come from different modules, so they need separate imports:

```typescript
import { betaZodTool } from "@anthropic-ai/sdk/helpers/beta/zod";
import { ToolError } from "@anthropic-ai/sdk/resources/beta/messages";
```

Inside the tool's `run` function, check the input and throw when it is invalid:

```typescript
if (!isValidUrl(input.url)) {
  throw new ToolError(`Invalid URL: ${input.url}`);
}
```

`isValidUrl` is your own function. Throwing `ToolError` reports the error back to the model. Its argument must be a string, as here, or text blocks, since the Claude API rejects an error result that holds any other content.